**`navigate`: inputs, URL rules and result**

`navigate` takes a `url` and, optionally, a `tab_id`, which falls back to the active tab. It belongs to the Claude API's browser use tool, `browser_toolset_20260801`, whose calls your application's executor carries out in its own browser. The `url` holds an `http` or `https` address, or one of the history keywords `"back"`, `"forward"` and `"reload"`:

```json
{ "url": "back" }
```

An address with no scheme is treated as `https://`, and every other scheme gets an error result. The successful result is a short acknowledgment, with a `browser_state` block added if the tab's URL or title changed.